The value of `_request_id` is taken from the Claude API's `request-id` response header by the Anthropic TypeScript SDK, which attaches it to the top-level object that most methods return. Quote this value whenever you report a request to Anthropic.

```typescript
const message = await client.messages.create({
  max_tokens: 1024,
  messages: [{ role: "user", content: "What is 2 + 2?" }],
  model: "claude-opus-5-6"
});
console.log(message._request_id);
```

The printed string has a form like `req_018EeWyXxfu5pfWkrYcMdjWG`.